**Q: I called `query()` in the Claude Agent SDK with a plain string prompt and it finished. I assume that conversation is gone now and I can't ask a follow-up?**

You can still follow up. A call that passes one prompt string to `query()` is a single-shot call, and that call does end once Claude has answered. To continue afterward, start a new call that resumes the session. The Agent SDK documentation explains resuming under "Continue, resume, and fork".

If follow-ups are the normal case for your application, as in a chat interface, consider streaming input instead. It keeps the session open while it runs, so your application sends each further message to the live session without starting a new call.